Two engineers at a podcast-hosting startup agree that their show-notes generator should use both a cheap Claude model and a highly capable one. They cannot agree on the wiring. One whiteboard sketch has the cheap model asking for help, and another has a lead model handing out chores.

Both sketches match known designs. Claude Platform calls the pairing of a lower-cost model with a frontier model a multimodel strategy, and it has two common patterns:

* **Executor and advisor:** an executor model escalates hard decisions to an advisor model.
* **Orchestrator and workers:** an orchestrator model delegates bulk work to lower-cost worker models.

Either one serves the same goal, which is to have most tokens billed at the lower rate. The engineers can compare the two in Anthropic's guide "Optimizing for cost and intelligence", which describes both strategies with measured examples and implementation options.